**`claude --version` works but Claude Code hangs when I start it. What should I check?**

*So weird! It prints a version number just fine, then freezes as soon as I launch it for real.*

For a crash or hang at startup, first confirm that the Claude Code binary exists and is executable. On macOS or Linux:

```bash
ls -la "$(command -v claude)"
```

In Windows PowerShell:

```powershell
Get-Command claude | Select-Object Source
```

Then confirm the binary can execute:

```bash
claude --version
```

These checks assume `claude` is on your PATH, meaning the shell can find it by name. Yours evidently can, since you get a version. Anyone who sees command not found from `claude --version` should fix PATH before running these commands.